**Claude Managed Agents and structured outputs**

Claude Managed Agents doesn't support structured outputs, the capability that makes Claude's responses follow a specific schema so that code can parse them. The supported route is the Messages API, where structured outputs have the status Available for all models. A developer who wants JSON outputs through `output_config.format` sends that request to the Messages API, and model choice doesn't restrict the feature there.